**Questions and answers: idle gaps, refreshes and rate limits in Claude prompt caching**

*Which number should I pull from my logs before picking a TTL?*

The TTL is how long a cache entry survives, either 5 minutes (the default) or 1 hour. Find the requests to the Claude API that share the same prompt prefix, then measure the time from the start of one to the start of the next. That start-to-start gap decides the choice.

*Am I charged for extending an entry's life?*

No separate charge exists. Whenever a request reads a cached entry, the timer resets at no additional cost beyond the read itself. This is true for entries with the 5-minute TTL and for entries with the 1-hour TTL.

*My report job runs every three hours. Will `"ttl": "1h"` help?*

Not directly. Once requests sharing a prefix start more than an hour apart, both TTLs have run out before the next request arrives. You can re-warm the cache on a schedule, which is also called pre-warming, or you can accept a cold miss, where the request finds no entry to read.

*Is cost the only reason to keep an entry alive?*

Throughput is a second reason. On the Claude API, cache reads are not counted toward input-token rate limits on most models. An entry that survives a pause therefore lets the next request's cached prefix stay outside that limit, which can raise effective throughput.

*Does the rate-limit benefit cover every model?*

It does not. Haiku 3.5 is the documented exception, so a workload on Haiku 3.5 should not plan around that benefit.